`response.stop_reason` is the attribute that Python code compares with `"refusal"` to detect a request declined by the safety classifiers of Claude Opus 5.6. The check follows the Messages API call, and the handling belongs inside the branch:

```python
response = client.messages.create(...)

if response.stop_reason == "refusal":
    # Handle refusal appropriately
    pass
```

The `...` stands for the request arguments, and `pass` marks where your handling goes. Code migrating from Claude Opus 5, Opus 4.8, 4.7, 4.6, 4.5, 4.1, or Claude Sonnet 5 can use this pattern.